A URL argument to `/claude-api managed-agents-onboard` swaps out the usual interview for Claude Managed Agents.

```
/claude-api managed-agents-onboard https://...
```

The page that the URL names replaces the interview. Without any argument, the command instead asks the user to describe the agent, covering what it should do and what kicks it off, before moving through the agent, the environment and a live test session. A quickstart name such as `deep-researcher` is a different kind of argument with its own path.